A quoting coordinator asks for a price on an inquiry and gets none, not even for part of it. She wants to know what stops an entire job. The intake form contract in the claude-for-manufacturing plugin names three conditions under which the `quote-build` skill blocks the whole inquiry.

The first is `bid_decision_state` set to `declined`: the estimator has turned the inquiry down, and reopening it is a new decision, not a quote. The second is `inquiry_state` set to `superseded`: a later revision of the inquiry exists, and that revision is the one to quote. The third is an absent `field_sources`, the object that maps each field to where it came from. Without that provenance, the estimator cannot verify anything on the form. She can check those three fields to find which applies.